**The `config/` directory of an MCP tunnel on Docker Compose**

`config/` sits inside the deployment directory of a Claude Enterprise MCP tunnel and holds two YAML files. `config/mcp-proxy.yaml` configures the stack's proxy, the `mcp-proxy` service. `config/tunnel-client.yaml` configures the `tunnel-client` service. Write both from the deployment directory, then set their permissions:

```bash
chmod 644 config/*.yaml
```

The reference Compose file mounts each config read-only into its own container.